The orchestrator-workers pattern needs N+1 LLM calls, as laid out in the Claude Cookbook recipe of December 19, 2024. One call goes to the orchestrator, the LLM that analyzes the task and defines the subtasks. The remaining N calls go to the workers, the LLMs that each carry out one subtask. A run with three workers therefore makes four calls. The recipe lists this call count among the pattern's limitations because it adds both cost and latency.